**Case study: picking a model for high-volume function generation with unit tests**

A team generates thousands of small functions a day through the Claude API, and every function comes with unit tests. Their options, from lowest to highest cost and capability among the newest models Anthropic measured, are Claude Haiku 5.5, Claude Sonnet 5.5, Claude Opus 5.5 and Claude Fable 5.2, the frontier model.

**Starting point.** The volume is high and the outputs can be checked, which is the situation where Claude Haiku 5.5 is the model to try first.

**Using the tests.** A verifier allows a two-pass plan: run every task at `low` effort, then re-run only the failures at `high`. In Anthropic's internal, directional tests, this cost about 40% less than running everything at `high` and reached the same pass rate. The plan depends on having tests or another verifier to identify the failures.

**If too many tasks still fail.** The first question is whether effort was lowered; if so, the team restores it. Otherwise they move one tier up, to Claude Sonnet 5.5, at its default effort. In the opposite case, with good quality and excessive spend, they would lower effort on the current model.

**Scoring the candidates.** The team divides spend by completed tasks and ignores per-token price as a ranking.

**When a newer version appears.** They rerun the comparison on their own tasks before switching, because an upgrade can raise or lower cost per task. Most upgrades cost less per solved task in Anthropic's coding tests, which is no guarantee for this workload.